**I'm only adding one new plugin to a Claude Tag Bundle. Why would that trip `plugin_limit_exceeded`?**

The limit counts the distinct IDs in the request's `plugin_ids`, not just the new ones. In the Claude Tag API, which is in beta for Claude Enterprise organizations, a request that adds a plugin to a Bundle fails with status `400` if `plugin_ids` holds more than 200 distinct IDs:

```text
plugin_ids: must hold at most 200 distinct entries when it adds one
```

A request carrying 200 existing IDs plus your new one has 201 distinct entries, so it's refused. Trim `plugin_ids` to 200 or fewer distinct IDs and send it again.